The MCP Apps Working Group standardizes the interoperability and security contract for interactive user interfaces over the Model Context Protocol (MCP). Two things are outside its scope. Host-specific product and design decisions belong to the hosts, which control their own user experience and visual design. Individual app implementations belong to their authors, who remain responsible for the apps they build on the MCP Apps extension.